**Q: I work in Claude Code most of the day. Do I have to download the ZIP and upload it somewhere to use the Scientific Problem Selection skill there?**

The ZIP upload is the Claude.ai route. Claude Code installs the Scientific Problem Selection skill through two plugin commands, run in this order:

```
/plugin marketplace add anthropics/life-sciences
/plugin install scientific-problem-selection@life-sciences
```

The first command adds the `anthropics/life-sciences` marketplace to Claude Code. The second installs `scientific-problem-selection` from that marketplace, which the `@life-sciences` suffix names. The skill you get is the workflow based on Fischbach et al., 2024, which guides scientists from initial ideation through project execution and can also be used for one step at a time.